`--static <output_path>` is the option that the skill-creator skill (anthropics/claude-plugins-official) tells Claude to use when generating the eval viewer in Cowork. The eval viewer, produced by `generate_review.py`, shows a user a skill's test results. Cowork has no browser or display, so this option writes a standalone HTML file instead of starting a server, and Claude offers a link the user can click to open it. With no server running, the viewer's "Submit All Reviews" button downloads `feedback.json` as a file. Claude reads it from there and may have to request access first.